Planning how to hire abroad involves framing the choice between an employer of record (EOR) and the company's own entity, knowing when to bring in tax, finance and HR, briefing outside counsel in a structured way, and keeping a lasting record of open gaps. Those four pieces make up a reference framework in Anthropic's claude-for-legal repository on GitHub: the `international-expansion` skill of the Employment Counsel Plugin, whose folder is `employment-legal`.